**A rollout plan for the head of design**

Leila has been asked who should get Claude Design and in what order. Anthropic recommends four phases for Team and Enterprise organizations, built around the design system that keeps projects on brand.

1. **Design system setup:** 2–4 trusted designers and design leads across brand and product design create and validate it, including product templates. Review output for brand consistency before proceeding.
2. **Design team onboarding:** the full design team stress-tests the design system across real projects, then refines it if needed.
3. **Product and UX onboarding:** product managers, UX researchers, and adjacent functions join for faster prototyping and collaboration.
4. **Broader organization:** the entire organization or specific departments get access.

In phases 3 and 4, Leila observes usage and gathers usability feedback. On Enterprise plans, custom roles with the Design capability (under Artifacts) can phase the access.